**On-call runbook: is the content moderation batch done?**

*Scope.* This runbook covers a nightly job that sends user comments to Claude through the Message Batches API, the part of the Claude API that processes many Messages requests asynchronously as one Message Batch.

*Step 1: get the batch `id`.* Checking on a batch by API requires its identifier, a string such as `msgbatch_01HkcTjaV5uDC8jWR4ZsDV8d`. The response to the create call contains it. If that response is gone, list the batches to recover the value.

*Step 2: pick a place to look.* There are two. The Console shows batch state at https://platform.claude.com/workspaces/default/messages/batches. The retrieval endpoint, `messages/batches/retrieve`, returns the batch object, and the Python SDK calls it like this:

```python
import anthropic

client = anthropic.Anthropic()
batch = client.messages.batches.retrieve("msgbatch_01HkcTjaV5uDC8jWR4ZsDV8d")
print(batch.processing_status)
print(batch.request_counts)
```

*Step 3: read `processing_status`.* This field reports the stage that the batch has reached. A new batch has the value `in_progress`. The value becomes `ended` when all requests in the batch have finished processing, and at that point results are ready. If the field still says `in_progress`, check again later.

*Step 4: read `request_counts`.* This object tallies the requests that are still processing and the requests with each result type. Right after creation, a batch of two requests reports:

```json
{"processing": 2, "succeeded": 0, "errored": 0, "canceled": 0, "expired": 0}
```

*Step 5: report both values.* The status `ended` says that processing is over, and it does not say that every comment was moderated. Put the `succeeded`, `errored`, `canceled` and `expired` counts in the handoff note beside the status.